**Does the Skill 9 Meta-Framework in Anthropic's bio-research plugin tell you how to get going, or does it just describe the process?**

It ends with a concrete getting-started plan. Skill 9 (Meta-Framework) is a reference file of the scientific-problem-selection skill in the bio-research plugin, part of Anthropic's knowledge-work-plugins GitHub repository. It guides a researcher through Skills 1-8, from ideation to execution planning. Its closing plan is divided into four time horizons: this week, this month, this quarter and this year. Each horizon has a numbered list of four steps. The week and month cover the planning work itself, while the quarter and year cover running the project and keeping the planning documents up to date.